The skill-creator skill in Anthropic's claude-plugins-official GitHub repository sets a realism standard for trigger eval queries, the prompts used to test whether a skill's description makes Claude invoke it. Each must be something a Claude Code or Claude.ai user would actually type: concrete and specific, with details such as file paths, context about the user's job, column names and values, company names, URLs and a little backstory. Lengths should vary, and some queries may be lowercase or contain abbreviations, typos or casual speech. Edge cases are preferred over clear-cut ones. `"Format this data"` and `"Create a chart"` are given as bad examples.